The claude-tag-oncall README says where a request for a missing connector belongs. If a tool the team keeps needing has no agent connector (an admin-configured connection that Claude holds), the durable fix is a workspace admin adding one for Claude. That ask goes in `oncall-init`, the setup skill run in the team's standing monitoring channel, while nobody is under pressure, and never in the middle of an incident. In an incident channel, the `incident-init` skill still says which data it is missing and how someone present can paste it.